A property-management portal runs maintenance scripts that Claude requests. Now and then a call arrives with no command in it, and the handler simply answers "ok" while the old shell carries on, hung process included. The input it ignored looks like this:

```json
{
  "restart": true
}
```

In the Claude API's bash tool (`bash_20250124`), this is Claude asking for the bash session to be restarted. Because the bash tool is a client tool, one that the developer's application executes, the portal has to do the work. It takes three steps: kill the current shell process, start a new one, and send back a `tool_result` block that confirms the restart. After that, commands run in a clean session, without the earlier working directory, environment variables or running processes.